**Briefing for developers: the CoDesign plugin and its engine documentation**

**What it is.** CoDesign is a plugin in the Claude marketplace on claude.com, where the entry is titled "Codesign". By its listing's account, it equips AI agents with a real design engine whose results are genuine, editable designs rather than flat images. Claude Code, Codex and PI are the agents given as examples.

**Where it runs.** The listing says the plugin runs on the user's machine and that no account is required. Among the included items, the Codesign component is marked "Runs on your computer".

**How the engine is documented.** The plugin's skill descriptions refer to CE.SDK and its CreativeEngine, and two of the included skills document them.

The first, named api, supplies authoritative TypeScript signatures for the CE.SDK CreativeEngine. Its description says to use it whenever the exact signature of an `engine.*` method is needed, or the types of its parameters, or its return type.

The second, named guide, is a lookup for CE.SDK Node.js reference docs, guides and configuration pages. Its material is prose explanations, recipes and concept docs, and its stated scope is everything the engine can do. Text, fills, colors, export, video and templates are among the areas it names.

**Using the two together.** A task involving export shows the division. The guide skill offers the explanation or recipe for exporting, and the api skill offers the exact TypeScript signature of whichever `engine.*` method the task requires.